**Q: Which tools does the LetsFG plugin expose for flights and hotels? Exact names, please.**

Among the tools on the LetsFG listing in the Claude marketplace, these deal with flights:

```
search_flights
search_flights_flexible_dates
find_airports
get_flight_results
get_flight_details
present_flight_options
book_flight
get_flight_booking
```

These deal with hotels:

```
resolve_hotel_city
get_hotel_results
get_hotel_details
present_hotel_options
book_hotel
get_hotel_booking
cancel_hotel_booking
```

The two groups run partly in parallel: each has a tool for results, one for details, one for presenting options, one for booking and one for getting a booking. The flight group adds `search_flights`, `search_flights_flexible_dates` and `find_airports`, while the hotel group adds `resolve_hotel_city` and `cancel_hotel_booking`. LetsFG lists these tools by name only, without parameters.